**Exam question with a model answer**

*Question.* A museum wants a Messages API service that reads scanned exhibit booklets, answers visitors in several languages with citations, and looks things up on a few approved websites. Can it be built on Claude Models on Google Cloud (Anthropic managed), the Claude API run by Anthropic and reached through a Google Cloud project? State what you would still verify.

*Model answer.* The offering's features come in four groups: Messages API features (model capabilities, tools, context management, files and skills), Claude Managed Agents, Claude Code with a Google Cloud project, and administration and compliance. This design draws on the first group.

PDF support and vision (images) handle the booklets. Citations, search results and multilingual support cover the answers, and batch processing suits the initial pass over the archive. Pre-built and custom Agent Skills are there if wanted.

Lookups can use the web search and web fetch tools. Both support dynamic filtering, and web domain restrictions are available for the approved-sites rule. Neither tool is beta. The same holds for bash, text editor, code execution, computer use, browser use, memory, tool search and custom tools, including async tools. The advisor tool is the beta one.

Speed and reasoning can be tuned through fast mode, effort and thinking (adaptive, extended, interleaved or preserved), and thinking can be turned off. Task budgets, per-message effort, progress updates and thinking titles are beta.

Two checks remain. Model support varies by feature and is stated under **Availability** on each feature's page. For a feature that no group lists, the Anthropic account representative can say whether it is available. The Models API is also offered.